Late in a long planning chat, an assistant built by a travel startup calls the server with a cart identifier that matches nothing. The developer finds that the earlier part of the conversation had been summarized and the original identifier was gone.

Under SEP-2567 (created 2026-03-11, status Final), which replaces Model Context Protocol (MCP) sessions with explicit IDs, the model rather than the server is responsible for threading an ID such as `basket_abc123` through every relevant call. The proposal names two failure modes: hallucinating a slightly wrong ID, and the ID falling out of context when the conversation is compacted. For the second, its guidance has the client ensure that the handle string survives compaction. On the server side, an optional `list_*()` tool lets a model recover after losing track of what it created.